**Q: What's the very last step in the initiating-coverage skill's quality checklist, and what happens if the report comes up short?**

A: The checklist, part of the equity-research plugin in anthropics/financial-services, ends with Actual Count Verification, where real counts are filled in before delivery. For the DOCX report, the page count must be 30-50, the chart count 25-35, the table count 12-20 and the word count 10,000-15,000. For the XLS financial model, the tab count should be 15+, and the numbers of historical and projected model years are recorded as well. A shortfall halts delivery: "If any count is below minimum, STOP and add content before delivery."